**Where's the full step-by-step for rolling back self-hosted Claude Managed Agents when grants are in use? I've been reading what shipped with the version we're returning to.**

You have the wrong release's copy. The full rollback steps for a server with workload authorization grants (the beta feature that gets an OAuth access token for each agent) are in the documentation inside the archive of the release that you're leaving, which is the newer one.

The older target may not have the feature at all: release 0.17 and earlier lack grants and can't start if `agent_identity.wag` is set. Before you begin the procedure, save the API's record of each active `wag` credential, using a caller that can read every vault, such as an `admin`.